**Calendar arithmetic: when undelivered Sealed Safety Data is lost**

Enterprise Frontier Safeguards (EFS, in beta) sends Sealed Safety Data, the encrypted prompts, responses, and model reasoning, to the bucket chosen under **Sealed Safety Data storage** on a workspace's **Enterprise Frontier Safeguards** card. The setting is required and offers nothing but the customer's own storage. Anthropic-managed storage doesn't take over when a write fails.

Take a request sent on Monday at 10:00 whose Sealed Safety Data can't be written. The deletion and restore times below all count from the request and are approximate.

| Bucket and platform | Rule | Time for this request |
| --- | --- | --- |
| Google Cloud Storage, restore deadline | Within about 46 hours, with each workspace kept on the bucket | About Wednesday 08:00 |
| Google Cloud Storage, end of retries | By about 72 hours, followed by deletion | About Thursday 10:00 |
| Amazon S3, Claude Platform | Deleted about 72 hours after the request | About Thursday 10:00 |
| Amazon S3, any other platform | Can be deleted as early as about a day after | As early as about Tuesday 10:00 |

Two readings of the table are easy to get wrong. On Google Cloud Storage, Thursday isn't the repair target: a bucket restored after about Wednesday 08:00 can lose this request's data, and once Anthropic deletes it, nobody can recover it. On Amazon S3, Anthropic's retries last a limited time, and the 72-hour figure belongs to Claude Platform only.

Request handling follows a separate limit. On either kind of bucket, the workspace keeps serving requests during a grace period of up to 24 hours, after which Anthropic might refuse them.